**What the tool runner reads from `toolset_name`**

`toolset_name` labels each call to the beta browser and computer toolsets of Claude's Python and TypeScript SDKs. It holds one of two values, `browser` or `computer`. The tool runner, the SDK helper that runs the agentic loop, uses that label as its routing key and hands the call to the toolset instance that matches. This routing is what allows an agent to put a browser instance and a computer instance in the same `tools` list.